**Q: I noticed something called the "Rivet Event-Driven API Orchestrator" in the Zoom plugin for Claude. What is that supposed to be?**

It is a use-case guide inside the Zoom plugin, a partner-built Claude plugin in the anthropics/knowledge-work-plugins GitHub repository that helps with planning, building and debugging Zoom integrations. The guide describes using Rivet to build a Node.js backend that does two jobs together: it handles Zoom webhook events, and it performs actions through the Zoom REST API. Both are done through Rivet's typed module clients. In practice the service you end up with listens for events coming from Zoom and can also call Zoom's APIs, all from one Node.js codebase.